A home-renovation planner keeps one long conversation with Claude per project. When the homeowner moves from demolition to painting, the developer wants Claude to follow new instructions. She also needs to manage a history that keeps growing. Her plan is to overwrite the system prompt and swap old turns for a summary. The app runs on a Claude model with preserved thinking through the Claude API.

Two features fit better: mid-conversation system messages, which are system messages placed partway through a conversation, and server-side context management, where context is managed on the server side. On models with preserved thinking, they take the place of editing earlier messages, rebuilding the system prompt or tools, and summarizing earlier turns in place.

Her original plan would invalidate every later thinking block (Claude's returned thinking), and the request could get a 400 error.